**OAuth Client Credentials (MCP extension)**

OAuth Client Credentials is an official authorization extension for the Model Context Protocol (MCP). It provides machine-to-machine authentication by using the OAuth 2.0 client credentials flow, and it requires no user interaction. The extension works only with MCP clients that explicitly support it, and it is never active by default.